The lifetime of a short-term API key on Claude Platform on AWS is the smallest of three limits: the duration you request, the expiry of the underlying credential, and 12 hours. Such keys are minted with a per-language token-generator package for cases where SigV4 signing isn't practical. A request for 24 hours yields at most 12, a request for one hour yields at most one, and no key outlives the credential behind it.